**Checklist: handing a grading pilot to the app owner in `/claude-api build-eval`**

In the `/claude-api build-eval` workflow, which builds an eval for a Claude-powered application, the grading method needs the app owner's approval. The owner reviews a pilot, meaning a small batch of graded cases. Check these items before asking.

- [ ] **The proposal shows its reasoning.** It names the criteria in use and those weighed and set aside, with a brief reason for each. The owner can then bring an excluded criterion back and need not guess whether it was overlooked.
- [ ] **Pilot output is on disk.** With `<flow>` standing for the flow under evaluation and `<id>` for a case ID, the files are:

```
.claude/hillclimb/<flow>/baseline/results.jsonl
.claude/hillclimb/<flow>/baseline/traces/<id>_rep0.json
```

- [ ] **The report exists.** The report builder has been run on the flow directory. The resulting `report.html` is what the owner reviews, and a chat summary does not replace it.
- [ ] **Artifacts are reachable.** Input PDFs or images, generated HTML, SVG or plots, and files written by the model must be visible before sign-off. In the full viewer, filling the `attachments` slots makes them render in the Transcripts tab. With the lite report, the handover message lists their paths.
- [ ] **The question is direct.** Ask whether the owner would have scored any case differently, and whether the grader misses something they value or penalizes something they don't mind.

One disagreement is enough to send the rubric back. Revise it, present a new batch, repeat until owner and grader agree, and then obtain an explicit yes for the final version.